**I'm building monitoring for Claude Managed Agents sessions and want to log blocked web access. What signal should I look for?**

Watch the `agent.tool_result` events. When the agent calls `web_fetch` on a URL that the tool's domain list (`allowed_domains` or `blocked_domains`) does not allow, the call returns an error result to the agent. That event has `is_error: true`, and its content names the error code `url_not_allowed`.

`web_search` behaves differently in Managed Agents (beta header `managed-agents-2026-04-01`). It omits the results that its domain list does not allow, so a disallowed site is simply missing from what the agent receives. Each tool carries its own list, which means the two tools can have different restrictions.